**How to map your records with /where-things-live in Claude for Nonprofits**

The fundraising plugin in Claude for Nonprofits, used in Claude Cowork, needs two things set up once: a map of your record locations, made with `/where-things-live`, and a voice guide, made with `/org-voice-guide`. All the other skills in the plugin rely on both. These steps cover the map.

1. **Check your settings.** Turn memory on and use a task that runs in the cloud. The skill still works without memory, but the map won't be saved for later chats.
2. **Skip the file gathering.** No documents are required. A general sense of where your team keeps each kind of record is enough.
3. **Start the task.** You could write: "I want to stop explaining where our records are in every chat. Can you ask me about each kind of record and put my answers in a map? Show me the map before you save it."
4. **Answer Claude's questions.** Claude asks about each kind of record, such as donor and gift records, grant files and budgets. When you don't know a location, say so. Claude offers to look in your connected tools, and you can update the map once you find the record.
5. **Review the whole map.** Claude displays it in the chat so you can correct any wrong location, then confirms that it is saved to memory. What gets stored is the name of the tool or place for each record, with no details from the records themselves.
6. **Connect the tools.** The map gives Claude a location, and a connector is what lets Claude open the record. Connect each tool on your map wherever a connector is available.